Human oversight documentation is required in the EU and not in the US, Australia's focus is on voluntary ethics frameworks, and Singapore's is on sectoral regulation. Those contrasts are offered as examples of what a draft AI policy should point out when an organization spans more than one jurisdiction. The instruction to Claude for that case is to draw on all the applicable model policies and flag their differences. Both the rule and the examples are stated in policy-starter, a skill in the ai-governance-legal plugin of Anthropic's claude-for-legal GitHub repository.